A ticketing startup moved its customer-service agent from Claude Opus 4.8 to Claude Opus 5 and kept the prompts unchanged. Cost per ticket rose, accuracy stayed flat, and the team is considering a rollback.

Anthropic measured this same migration in a support-desk evaluation. Prompts written for Claude Opus 4.8 cost more per ticket on Claude Opus 5, with no change in accuracy. After a prompt audit, which finds text written for a different model, Claude Opus 5 was both cheaper than the unaudited version and more accurate. The accuracy gain was outside the noise.

Before rolling back, the startup can run the audit from the Claude API skill that ships with Claude Code, review the proposed diff, and measure cost and accuracy again on its own tickets:

```text
/claude-api prompt-audit
```